**What should my mock of a resumed stream emit first?**

*Writing test fixtures for Resumable Messages (beta, Claude API). The paused stream's text block stopped at "An ind". For the follow-up request, do I start the fixture with the new text?*

Start with the beginning of the block. A resuming request's stream sends the incomplete block again from its start, so the fixture opens an empty text block, repeats the old output flagged as replayed, and only then delivers new output:

```sse
event: content_block_start
data: {"type": "content_block_start", "index": 0, "content_block": {"type": "text", "text": ""}}

event: content_block_delta
data: {"type": "content_block_delta", "index": 0, "replayed": true, "delta": {"type": "text_delta", "text": "An ind"}}

event: content_block_delta
data: {"type": "content_block_delta", "index": 0, "replayed": false, "delta": {"type": "text_delta", "text": "ex speeds up"}}
```

Joining both deltas gives "An index speeds up".